A buyer receives word that a vendor caused a defect and wants to know whether that explanation clearly won or barely beat other theories, and which defect report it came from.

The determination block of the supplier-caused flag contract in Anthropic's claude-for-manufacturing plugin answers both questions. It requires `contract_version` (an integer), `site`, and `ncr_ref`, which names the originating NCR, or nonconformance report. It requires `is_leading_candidate`, a boolean saying whether this was the top-ranked causal chain or a lower one, and `competing_candidates`, a list of the other candidate causes and their standing. The contract explains that a leader among three near-equals is a different claim from one clearly ahead. One field is looser: `capa_ref` points to the 8D corrective-action report where one has been drafted, may be null, and is marked "Degrades" instead of required.